**I added a plugin marketplace in claude.ai last month and no longer want it. Where's the remove button?**

It's under **Add**, which is easy to overlook when you're trying to delete something:

1. Go to the plugins page at claude.ai/customize/plugins, select **Add**, then **Manage marketplaces**.
2. Open the menu beside the marketplace and select **Remove**.
3. In the **Remove marketplace?** dialog, select **Remove** to confirm.

Read that dialog before confirming. Removing a marketplace you added uninstalls the plugins you installed from it, and the dialog lists any plugins that will go with it. A marketplace whose menu says **Managed by your administrator** can't be removed.